**Who controls spend caps**

Spend caps in Claude for Government limit how much an organization can spend from its billing account, the tenant's pool of credit, in a 5-hour or 7-day window. Tenant administrators set them. Organization owners have read-only access: they can see their own caps on their organization's Billing page, but they cannot change them.